**How does a Claude Managed Agents agent know whether a request deserves a full workflow run or just a normal reply? I don't want a fleet of agents spun up for one contract.**

You draw that line in the agent's `system` prompt. With dynamic workflows enabled, the agent starts a run (a background, multi-agent execution of a program it writes) when its prompt says the task calls for one. A contract-review agent can use this:

```text
You review contracts. When you're asked to review more than a few contracts, start a workflow run that reads them in parallel and combines the findings. Review one or two contracts yourself, without a run.
```

Name both the big tasks that warrant a run and the small ones to handle alone. No API call starts a run, though a user can ask for one in a `user.message`. Workflows are part of the Managed Agents beta and need the `multiagent_20261001` type, which Amazon Bedrock doesn't accept.